**Worked example: a fact check with Research Report Writer**

Suppose an analyst has seen two different figures for the same quantity, one in a PDF and one on a web page, and wants them checked. The analyst has added Research Report Writer, a plugin from the Claude marketplace on claude.com. This walk-through follows what the plugin's listing says happens.

1. **The request.** The analyst asks for a fact check. That is one of the uses named in the description of research-report, one of the plugin's two components; the others named there include a report, a briefing, a literature review and a comparison.
2. **The material.** The analyst pastes links to both documents, and Claude takes them. Had no links been supplied, the listing says Claude can find sources.
3. **The reading.** Claude goes through the text of the PDFs and web pages that matter most.
4. **The evidence.** The research-report component answers the question using figures and quotes lifted from the sources' own text.
5. **The conflict.** If the two documents really do differ, Claude shows the disagreement.
6. **The gaps.** Anything that Claude was unable to read is listed, so the analyst can see which material played no part in the answer.

The analyst ends up with what the listing calls "a short report with the source beside each figure", which here means that each of the two competing numbers appears with the document it came from.